Regulatory Legal is a plugin for Claude Cowork and one of twelve practice-area plugins for legal teams. It does four jobs. The plugin watches regulatory feeds, diffs new rules against a team's policy library, tracks comment deadlines and open gaps, and writes a digest for the team to read on Monday morning. It ships with regulatory-change skills, including /policy-diff, /reg-feed-watcher and /cold-start-interview, as a starting point.